The no-gap change method for a Claude Enterprise MCP tunnel on Docker Compose keeps a single host serving while an edit rolls out. It works by overlap: you start a second Compose project from the same deployment directory, and you stop the first project only afterward. The standard Docker Compose deploy behaves differently, because the host takes no new requests until the open calls end and the new tunnel client connects. The overlap method is available only when four conditions hold, which cover the tunnel client limit, the services and the settings in `docker-compose.yaml`, and the Docker network that the MCP servers use.